**We call Claude on Amazon Bedrock and also through Claude Platform on AWS. Both are AWS, so the same 1.1x US-inference rule covers both?**

Only the second one. Anthropic's 1.1x data residency multiplier, charged for US-only inference on Claude 4.6 and later models, applies on Claude Platform on AWS, the first-party Claude API and Claude Models on Google Cloud (Anthropic managed). On Claude in Microsoft Foundry, it applies to deployments that use the US Data Zone Standard deployment type.

Amazon Bedrock is partner-operated and has its own independent regional pricing. The same holds for Claude Models on Google Cloud (Google managed). For those two platforms, take your numbers from the Amazon Bedrock or Google Cloud price list instead of multiplying Anthropic's rates by 1.1.